**Worked example: the smallest TypeScript `SessionStore`**

In the Claude Agent SDK, a `SessionStore` mirrors session transcripts to your own backend. The TypeScript example below implements only the two required methods and uses a `Map` where a real database would go.

```typescript
import type {
  SessionStore,
  SessionKey,
  SessionStoreEntry,
} from "@anthropic-ai/claude-agent-sdk";

const rows = new Map<string, SessionStoreEntry[]>();

const toId = (key: SessionKey) =>
  JSON.stringify([key.projectKey, key.sessionId, key.subpath ?? null]);

const store: SessionStore = {
  async append(key: SessionKey, entries: SessionStoreEntry[]): Promise<void> {
    const id = toId(key);
    rows.set(id, [...(rows.get(id) ?? []), ...entries]);
  },
  async load(key: SessionKey): Promise<SessionStoreEntry[] | null> {
    return rows.get(toId(key)) ?? null;
  },
};
```

The local `toId` function uses all three fields because a `SessionKey` addresses exactly one transcript. `projectKey` is a stable, filesystem-safe encoding of the working directory, and `sessionId` is the session UUID. `subpath` is optional: it is present when entries belong to a subagent transcript or a sidecar file, and a key without it refers to the main transcript.

The function copies `subpath` into the identifier without parsing it. Values follow the on-disk layout, such as `subagents/agent-<id>`, but an adapter should handle them as an opaque key suffix.

`append` adds to what is already stored instead of replacing it, since the SDK calls it with batches of entries as the query runs. Every entry is a JSON-safe object, one per line in the local JSONL file.

This store has one gap that matters for agents that use subagents. The SDK discovers subagent transcripts during resume by calling the optional `listSubkeys` method. The example leaves that method undefined, so resuming from it restores the main transcript only.